A listing in Anthropic's directory can carry an image and four links for a Claude Code plugin: documentation, support, privacy policy, and terms of service. The directory takes these from the manifest, `.claude-plugin/plugin.json`, on submission, and they make no difference at load time because Claude Code ignores them. The image must be a file inside the plugin, referenced by path in `icon`. The links must be `https://` URLs, set in `documentationUrl`, `supportUrl`, `privacyPolicyUrl`, and `termsOfServiceUrl`.

```json
{ "name": "deploy-tools", "icon": "./logo.png" }
```